`web_fetch_20260209`, `web_fetch_20260309` and `web_fetch_20260318` are the web fetch tool versions on Claude Platform that support dynamic filtering, where Claude filters fetched content with code before it reaches context.

* `web_fetch_20260209`: dynamic filtering only.
* `web_fetch_20260309`: dynamic filtering and cache bypass.
* `web_fetch_20260318`: the latest, adding response inclusion control for agentic workflows.

Since they use dynamic filtering, none of the three is eligible by default for Legacy ZDR or EFS ZDR (ZDR stands for Zero Data Retention).